An organization may need to find high-impact AI use cases specific to its industry, build effective business cases that win cross-functional support, and drive AI upskilling and adoption among its teams. Anthropic addresses all three while explaining how to implement its three-step approach to enterprise AI transformation. The document that does this is the Enterprise AI Transformation Guide.